**Constrained product (Cyber Verification Program)**

A constrained product, in Anthropic's Cyber Verification Program (CVP), is something an organization built that its customers use for defensive security work. Those customers can't direct the model or see its raw output. Anthropic is accepting constrained product applications for Defense Access, the CVP tier for work such as security operations, incident response, and malware analysis. Data retention is required and must be on. Each product needs its own approval after the organization is approved for a CVP tier.